A golf club's booking system produces a tee-time workbook using the ready-made Excel capability that Anthropic maintains. The club signed off on how it works, and the developer wants it to stay that way until she chooses to retest.

Anthropic's pre-built Agent Skills on the Claude API, such as `xlsx`, receive new versions as updates are made. Their versions are dates, for example `20251013`, unlike the `skver_01...` IDs of custom Skills. A request that sets `"latest"` or omits `version` gets the newest one, while an exact version keeps behavior stable.

In the Python SDK's Messages API call, the date stands for whichever version she tested:

```python
container = {
    "skills": [
        {"type": "anthropic", "skill_id": "xlsx", "version": "20251013"},
    ]
}
```

The value is a string, so it stays quoted although it looks numeric. The request still needs the code execution tool.